**Should the uploaded document and my question go in two separate messages, or one? Asking for PHP with the Claude Files API.**

Put them in one user turn. The turn's `content` is an array holding a `document` block that points to the file by ID, followed by a `text` block with your instruction. With the Anthropic PHP SDK, where `$file` is the object that `$client->files->upload()` returned, the request looks like this:

```php
$message = $client->messages->create(
    model: 'claude-opus-5-6',
    maxTokens: 1024,
    messages: [['role' => 'user', 'content' => [
        ['type' => 'document', 'source' => ['type' => 'file', 'fileID' => $file->id]],
        ['type' => 'text', 'text' => 'Summarize this document.'],
    ]]],
);
```

The Files API is out of beta, so no beta header is needed on SDK 0.43.0 or later.